Marta administers Claude Enterprise for a hospital network with the unified HIPAA configuration applied, the setting for organizations that handle protected health information under a Business Associate Agreement. An Owner turned on the cloud toggles, yet engineers assigned to the organization's custom roles still can't use the features.

The missing piece is role permissions. When an organization uses custom roles, the permissions for these features have to be added at **Organization settings > Roles** so that members holding those roles can use them.

Marta checks each role against what its members need. Remote Control in Claude Code requires two permissions together: the cloud sessions permission and the **Claude Code remote control** permission. Granting only one of them isn't enough. Scheduled tasks have a permission of their own, which she adds separately for roles that should use them.